`CreateInference`, `CreateBatchInference` and `CountTokens` are three different AWS IAM actions under the `aws-external-anthropic` prefix on Claude Platform on AWS, even though their routes all begin with `/v1/messages`. `CreateInference` permits synchronous inference through `POST /v1/messages`. `CreateBatchInference` permits submitting a message batch through `POST /v1/messages/batches`. `CountTokens` permits token counting through `POST /v1/messages/count_tokens`. Holding one of them does not authorize the routes of the other two.